**First fix ever, and I get `mcp_authentication_failed_error`. Should I sign in to Sentry again?**

Check the URLs before you do. In the Sentry autofix quickstart for Claude Managed Agents, this error on the first fix, like `sentry-login` printing `validation status invalid`, has two possible causes. The credential's URL may not match the MCP server URL in `agent.yaml`, and the platform pairs credentials with servers by URL. Alternatively, your Sentry organization may reject the user-bound MCP OAuth token, for example through SSO enforcement or a similar policy. If the URLs match, another sign-in will not help, and the "Known limitations" part of the quickstart's README is the place to look.